**Q: We have a working Java agent on Claude Opus 5.6 that loops over `BetaMessage` objects from the tool runner. How much of the builder has to change to stream?**

Nothing in the builder changes. The Java SDK's beta tool runner is constructed identically for both modes, with `calculateSum` standing for your previously defined tool:

```java
BetaToolRunner runner = client.beta()
    .messages()
    .toolRunner(MessageCreateParams.builder()
        .model(Model.CLAUDE_OPUS_5_6)
        .maxTokens(1024)
        .addUserMessage("What is 15 + 27?")
        .addTool(calculateSum)
        .build());
```

What changes is the thing you iterate. `for (BetaMessage message : runner)` gives complete messages. Iterating `runner.streaming()` gives a stream for each turn instead:

```java
for (StreamResponse<BetaRawMessageStreamEvent> stream : runner.streaming()) {
    try (stream) {
        stream.stream().forEach(event -> IO.println("event: " + event));
    }
}
```

Close each `StreamResponse` after use, as the `try (stream)` block does.